**Q: I'm starting on an SAP CAP project and I use Claude. Is there anything in the Claude marketplace built for that kind of work?**

Yes. The Claude marketplace on claude.com lists a plugin called the SAP CAP MCP Server. CAP stands for SAP Cloud Application Programming Model, and the listing describes the plugin's purpose as "AI-assisted development of SAP Cloud Application Programming Model (CAP) projects." According to the listing, it makes two kinds of material searchable: CDS models and the CAP documentation. For a developer working on a CAP project, that means the SAP CAP MCP Server covers lookups in models as well as lookups in the documentation. The marketplace page includes an "Add to Claude" link.